A news-digest service runs summarizing agents on a self-hosted Claude Managed Agents server. Some of the pages that they open are enormous, with long comment threads under a short article, and the developer wants the model to take in less of each one.

The server setting `web_tools.max_content_tokens` is built for this. It limits how many tokens of each fetched page the model reads, so the cap applies per page retrieved with the `web_fetch` tool. It is a server-wide limit and covers every agent on the server, not only the digest agents. The developer adds the setting and applies the change. On a server where web tools are still off, adding `web_tools.max_content_tokens` also turns them on, as adding either of the domain settings does.